**Paddle MCP server: reports and analysis**

The Paddle MCP server, a remote and hosted Model Context Protocol server, includes reporting among its listed capabilities. According to the Paddle listing on the Claude marketplace, an agent connected to the server can generate reports. The same agent can analyze three named subjects, which are revenue, refunds, and transaction patterns. The listing's wording is "Generate reports and analyze revenue, refunds, and transaction patterns."